Claude Mythos 5 and Claude Fable 5 were the subject of the Claude Platform update of July 1, 2026, in which Anthropic restored access to both. The two models had launched together on June 9, 2026, with the IDs `claude-mythos-5` and `claude-fable-5`. Anthropic published a statement with more information at anthropic.com/news/redeploying-fable-5.